# Questions and answers: configuring hooks in the TypeScript Agent SDK

**Which type configures a hook?**
`HookCallbackMatcher` does. It groups one or more callbacks with their settings:

```typescript
interface HookCallbackMatcher {
  matcher?: string;
  hooks: HookCallback[];
  timeout?: number;
  onFailure?: "continue" | "block";
}
```

**Which of its fields are required?**
Only `hooks`, the array of callbacks. The `matcher` string, `timeout` and `onFailure` can all be omitted.

**Is the timeout set per callback, and in what unit?**
It is set on the matcher, for all hooks in that matcher, and the number is in seconds.

**How do I stop an action when my callback fails?**
Set `onFailure: "block"`, which blocks the action upon a callback failure. The only other accepted value is `"continue"`.

**What is passed to each callback?**
A `HookCallback` gets three arguments: the event's input typed as `HookInput`, a `toolUseID` that is a string or `undefined`, and an options object whose `signal` is an `AbortSignal`. It returns a `Promise<HookJSONOutput>`.

**What can a callback read no matter which event fired?**
The fields of `BaseHookInput`, which all hook input types extend. `session_id`, `transcript_path` and `cwd` are strings that are always present.

**Which base fields need a check for `undefined`?**
Seven are optional: `prompt_id` (Claude Code v2.1.196 or later), `permission_mode`, `effort`, `model`, `context_window`, `agent_id` and `agent_type`. Two of them are objects. `effort` has the shape `{ level: string }`, and `context_window` has the shape `{ context_window_size: number }`.